Before each quarterly review, a project coordinator named Tomasz opens several planning files stored in his Google account, copies long passages and pastes them into a Claude conversation. He already uses Claude's Google Calendar connector to check who is attending the review, and he wonders whether the files can reach Claude with less manual work.

Claude's Google Drive connector is built for this. A connector gives Claude access to an outside service, and this one lets Claude search a person's Drive files and read them. With it connected, Tomasz can ask Claude to look for last quarter's plan and tell him what it says about staffing.

Google Drive is its own connector, separate from Google Calendar. The calendar connector answers questions about meetings, attendees and availability and manages events, while finding and reading files belongs to the Google Drive connector.